A wedding-planning service runs its agent on servers it operates itself. The developer wants each conversation to begin with notes on the couple's venue, guest list and vendors, and has started sketching a custom loader because she assumes self-hosting needs a different API call.

She can drop the loader. Claude Managed Agents (beta on the Claude API, header `managed-agents-2026-04-01`) provides memory stores, which hold the lasting copy of an agent's memories. A session on a self-hosted environment attaches them exactly as a session on a cloud environment does. She lists the stores in the `resources` field when creating the session; in C# and Go the field is spelled `Resources`.

One limit shapes her design: a session accepts up to 8 memory stores. Separate stores for venue, guests and vendors fit comfortably, but one store for each of twenty vendors would not fit in a single session.